**Q: Can code in a limited sandbox spin up another agent or session if it uses our own org's key?**

No. For Claude Managed Agents (beta), these Claude API calls are restricted from a `limited` cloud sandbox whichever organization owns the key:

- creating or updating agents, sessions, environments or deployments
- sending session events
- running or unpausing a deployment

A key from the session's organization gets 400. A key from another organization gets either 400 or 403. These errors roll out to sandboxes in stages from December 14, 2026, so such a call may still work for now, and it should be moved out regardless.